`STATUS_DUPLICATE_SIGNAL_REQUEST` is value 8 in the Zoom RTMS enum `RTMS_STATUS_CODE` and reports a duplicate signaling connection. Two related codes concern media data connections. `STATUS_MEDIA_DATA_ALL_CONNECTION_EXIST`, value 15, means that all media data connections already exist, and `STATUS_DUPLICATE_MEDIA_DATA_CONNECTION`, value 16, means a duplicate media data connection. These meanings are given in the RTMS data-types reference of the partner-built Zoom plugin for Claude.